**Server says "Disabled for this project". Do I need to remove it and add it again?**

No, you can switch it back on. The Claude Code status `⊘ Disabled for this project (re-enable via /mcp)` means the MCP (Model Context Protocol) server's name is in the project's `disabledMcpServers` list. Start a Claude Code session, open the panel, and re-enable the server there:

```
/mcp
```

Both `claude mcp list` and `claude mcp get <name>` print this status, and `get` does so without connecting. Don't confuse the list with the similarly named `disabledMcpjsonServers` setting, which rejects `.mcp.json` servers and produces the `Rejected` status instead.